**The "Set up programmatic access" toggle**

**Set up programmatic access** is a toggle shown while creating an MCP tunnel in the Claude Console (MCP tunnels on Claude Platform are in research preview). It starts switched off, and it appears only if your role can manage federation rules. For other roles the Console displays a notice in its place, and the tunnel stack in your network uses the manual flow, where you supply the token and certificates yourself. The remaining creation steps are identical in both cases.